An app developer at an events company is designing the call screen for a React Native app on Zoom Video SDK. He wants what users see on screen to stay reliable during a call, and he is deciding how the interface should get its information.

According to the `zoom-video-sdk-react-native` skill in the Zoom plugin of the anthropics/knowledge-work-plugins repository, "Event-driven design is required for robust UI state." UI state is the data that determines what the interface displays. The skill treats events as a requirement here, and it summarizes its Event Handling Pattern as "event listener to state routing": listeners receive events, and those are routed into the app's state.

He can follow that pattern in `examples/event-handling-pattern.md`. The skill's lifecycle also places listeners right after init and before join, which tells him when to set them up.